# Decision guide: where to start before offering EFS to your customers

Work through these questions in order if you plan to serve Claude to your own customers (end customers) and are considering Enterprise Frontier Safeguards (EFS).

**1. Is it EFS or zero data retention that you want to offer?**
The requirements for promptable and non-promptable offerings govern EFS for end customers. If your goal is zero data retention (ZDR), begin somewhere else: check which end customers are eligible.

**2. How is each offering classified?**
Every offering is either promptable or non-promptable, and you decide the next steps offering by offering. Most EFS requirements hinge on this label. It fixes who may be served with EFS and how many user profiles you need, user profiles being the IDs you attribute requests to.

**3. Is a non-promptable offering running on a cloud platform?**
If so, pause. Ask your account team which EFS requirements apply, and do it before creating a single user profile. Claude Platform on AWS counts as a cloud platform for this purpose.

**4. Where will end-customer traffic be served from?**
The default answer is an external organization, which serves all end customers and stays separate from the organization you use internally. Two platforms replace it with something else:

| Platform | Serve end customers from |
|---|---|
| Claude Models on Google Cloud (Google managed) | A separate project |
| Amazon Bedrock | A separate account |

You don't need one container per classification. Promptable and non-promptable offerings are allowed to share the external organization, and on those two platforms they may share the separate project or account.